A data loss prevention (DLP) analyst named Hana keeps a list of hashes of known files and wants to see whether any artifact from a Claude chat matches one. Her first script downloaded every artifact in full and hashed each locally, which also meant fetching many identical copies.

The Claude API's compliance endpoint `GET /v1/compliance/apps/artifacts/{artifact_version_id}` removes that step. Its response carries `md5` and `size_bytes`, and both are computed over the UTF-8 encoding of the artifact text. A DLP consumer can use them to dedupe artifacts or to match hashes without downloading every artifact.

Hana now reads the two fields from the metadata, compares them with her list, and calls the sibling `/content` endpoint only for the versions whose text she actually needs to read.